To find out whether a interview-practice coach ever rewrites its history, a developer plans to submit a large pile of recorded sessions to Claude Sonnet 5.6 as one batch and count the errors. Zero errors would mean the migration can ship.

That count would mislead. The test targets the prefix check, in which the API verifies that the system prompt, tools and earlier messages before a returned thinking block are unchanged. A batch item that fails this check returns no error by default, and the API can drop its failing thinking blocks. Edited histories would pass unnoticed.

The sessions should be replayed on Claude Sonnet 5.6 outside a batch, as ordinary Messages API requests. There, a failed check returns a "bound to a different conversation" 400 error by default, which exposes the edits.